Nikhil runs two Claude projects, one for a web storefront and one for its backend. Working in the storefront project, he wants Claude to look at what the backend project has done and manage its threads, so that he can stop copying status notes between them.

Projects (public beta on Pro, Max, Ultra, Team and Enterprise) are conversations in which Claude starts a thread for each task. The setting **Let Claude access this project from elsewhere** decides whether Claude in your other projects can read this project and manage its threads.

The setting belongs to the project being read, so Nikhil opens the backend project, goes to **Project settings** from the gear in its header, and turns it on in the General section. It is off by default, unless you allowed access in Claude Duet, so it's worth checking if you did.